**Q: How can I show live token usage and elapsed time while a dynamic workflow runs from the Python Agent SDK?**

A: Read the `TaskProgressMessage` events, which arrive every few seconds while a Claude Code dynamic workflow (a background script coordinating subagents) is running. Each has a `usage` dict exposing `tool_uses`, `total_tokens` and `duration_ms`. The related `TaskNotificationMessage` carries `status` and `summary` fields.

```python
if isinstance(msg, TaskProgressMessage):
    tools = msg.usage.get("tool_uses", 0)
    tokens = msg.usage.get("total_tokens", 0)
    seconds = msg.usage.get("duration_ms", 0) / 1000
elif isinstance(msg, TaskNotificationMessage):
    print(msg.status, msg.summary)
```

Put this inside your loop over `query()`. Given how often progress arrives, consider throttling the output, for example to one line per eight or so new agent tool calls. SDK 0.2.90 and later bundle a compatible CLI.